An event list that works for a scheduled deployment in Claude Managed Agents (beta) may not be valid when creating a session, the agent instance that runs within an environment. Session creation allows only `user.message` and `user.define_outcome` in its `initial_events`, whereas a scheduled deployment's field of that name accepts a type that sessions refuse. The type to remove before reusing the list is `system.message`.